A solutions architect drafting a plan for a consultancy wants to know which permissions Zoom's board service says it supports, and whether any of them concerns writing. The Whiteboard MCP reference in the partner-built Zoom plugin for Claude, part of the anthropics/knowledge-work-plugins repository, reports what the server published about itself. The protected-resource metadata for Zoom Whiteboard MCP advertised three supported scopes, meaning OAuth permissions:

```text
whiteboard:write:whiteboard
whiteboard:read:list_whiteboards
whiteboard:read:whiteboard
```

One of the three is a write scope and two are read scopes. The two read scopes are also the ones that the reference includes in the required user OAuth scope set for the tools `list_whiteboards` and `get_a_whiteboard`. The architect can cite the list as what the metadata advertised when it was observed.